**What exactly makes `defer_loading: true` special when a tool is added mid-conversation? I'd like the reason, not just the recipe.**

It comes down to what gets compared. With preserved thinking on the Claude API, on models such as Claude Fable 5.2 and Claude Haiku 5.5, each `thinking` block's `signature` records the prefix that produced it: the `system` prompt, the `tools` and the earlier messages. A deferred tool that nothing has referenced yet lies outside that compared prefix, so appending it leaves the match intact.

The condition is narrow. It doesn't extend to regular tools, which must never be appended, or to editing existing entries. After appending the deferred tool, announce it with a `tool_addition` block in an appended `role: "system"` message (beta `mid-conversation-tool-changes-2026-07-01`).